# Account types and sign-in for Claude's Microsoft 365 connector

The Microsoft 365 connector lets Claude search, analyze, and act on information in SharePoint, OneDrive, Outlook, and Teams. It recognizes two kinds of Microsoft account. A work or school account needs its organization to set up the connector first. A personal account, such as an Outlook.com, Hotmail, Live, or MSN account, needs no administrator and connects Outlook and OneDrive.

When Claude asks which account to connect, the choices are **Personal account** and **Work or school account**. Each option accepts only its own kind of account, so the first check after a failed sign-in is whether the selected option matches the account being used.

Sometimes the question never appears, and the right response depends on the account. Someone with a work or school account should confirm that this is the account they are signing in with. On Claude's Team and Enterprise plans, work or school accounts are the only kind supported. Someone with a personal Microsoft account on a Free, Pro, Max, or Ultra plan should make sure they are using Claude on the web. It is also possible that Microsoft 365 is already connected.

On Free, Pro, Max, and Ultra plans, moving between a work or school account and a personal account takes a disconnect followed by a new connection. The user opens their connectors at claude.ai/customize/connectors/yours, selects **Microsoft 365**, and selects **Disconnect**, which appears on the page or in its three-dot menu. They then connect again with the other account.